An integration that inventories a Claude Enterprise organization's plugins, downloads their files for review, and validates a marketplace before connecting it can do all three with one scope. Every `GET` endpoint of the Plugins API, archive downloads among them, falls under that scope, and so does marketplace validation. The scope to put on the Enterprise Admin API key is `read:plugins`.